**`disabled_features` and `access_policies` compared**

The Claude Office add-in, configured with the claude-for-msft-365-install plugin, has two keys for restricting features. `access_policies` is the IAM-shaped successor to `disabled_features`.

| | `disabled_features` | `access_policies` |
|---|---|---|
| Manifest value | Comma-separated feature slugs | JSON array of allow/deny statements |
| Coverage | Locks the listed features | Everything `disabled_features` does, plus conditions, allowlists and per-statement attribution |
| Document scope | Applies everywhere | Everywhere without a `resource`; only matching documents with one |

A statement that has no `resource` behaves exactly like a `disabled_features` entry, so the feature is off for everyone. Adding a `resource` narrows the rule to documents identified by Purview sensitivity label or, for the open document, by file path.

Two slugs show why the scope matters. `addin.access` is a kill switch under which the add-in refuses to run, and it almost always wants a document `resource`. `file.upload` blocks attaching files to the conversation and is usually scoped the same way. This policy denies the add-in only on documents that carry a given label:

```bash
access_policies='[{"effect":"deny","action":"addin.access","resource":{"type":"open_file","identifiers":[{"type":"mip_label_guid","equals":"<guid>"}]}}]'
```

Writing a policy usually involves fetching label GUIDs from Purview, so the recommended route is the plugin's guided access-policies command, whose result is then passed as one more manifest key. The policy goes in the manifest or in the bootstrap endpoint (the organization's own HTTPS source of per-user config). It is not among the eight keys that Anthropic's Entra app carries as extension attributes, and a policy with more than one statement soon exceeds an attribute's 256-character cap anyway.